**What will the Claude for Manufacturing setup want to know about our certifications and suppliers?**

Group 8 of the interview in the plugin's `onboarding` skill covers four things. First come the standards your plant is certified to, such as ISO 9001, AS9100 or IATF 16949, each with its revision. Second are the standard quality clauses you impose on suppliers: material certs, first article inspection, PPAP submission level and right-of-access for audits. Third are your standard commercial terms, meaning payment, freight, packaging, liability and tooling ownership. The last item is your approved suppliers, organized by commodity, with bar stock, castings, black oxide and heat treat as examples. Like every group in that interview, this one can be deferred, in which case it goes on the gaps list with the affected skills named.